On a sprint board at a wine distributor sits a two-week ticket: "Write a new client library for our in-house agent server." The team's cellar-inventory agent is moving off Anthropic's hosted Managed Agents service, and someone assumed that the calling code must be rebuilt.

The ticket can shrink a great deal. A self-hosted Claude Managed Agents server has the same API as the hosted service, and the official SDK, cURL and the `ant` CLI can all call it. Exactly two things differ:

* **Base URL:** it becomes the address of the team's own server.
* **API key:** it becomes the server API key, which takes the place of a Claude API key.

The SDK and the `ant` CLI read those values from `ANTHROPIC_BASE_URL` and `ANTHROPIC_API_KEY`, so switching over is a matter of setting both variables.